**Saving a new key on a Linux VM**

An IT contractor named Wen maintains one Linux virtual machine that carries Claude Code session traffic for a client. She was about to open the credential file in an editor and paste a fresh value over the old one.

Claude Code's self-hosted Agent Proxy has a key script for this job. Wen follows the key rules from the proxy's setup and writes the new Agent Proxy key to the existing file. She starts the script in her own terminal:

```bash
sudo -u agent-proxy bash /usr/local/sbin/save-agent-proxy-key
```

Only then does she issue the key, and she pastes it when the script asks for it. The script prints `Saved`.

One case needs an extra step. If the old key was already wrong, expired, or revoked, Wen restarts the proxy next:

```bash
sudo systemctl restart agent-proxy
```